When the last check fails in a trade-show organizer's exhibitor paperwork tool, Claude reports the problem and the run ends there. The developer has been restarting the whole job by hand.

A workflow written in an Agent Skill's `SKILL.md` (the instruction file Claude reads when the Skill becomes relevant) can close with a verification step that names the earlier step to go back to on failure. Anthropic's PDF form filling example ends like this:

```markdown
**Step 5: Verify output**

Run: `python scripts/verify_output.py output.pdf`

If verification fails, return to Step 2.
```

Step 2 there is creating the field mapping, where values are entered for each field. The no-code research synthesis example does the same with "If citations are incomplete, return to Step 3", and its Step 3 is cross-referencing claims. The exhibitor tool needs one comparable sentence at the end of its final step, giving the number of the stage that Claude should redo.